**Running plugin logic when a Claude Code event occurs**

A plugin author who wants something to run by itself whenever a Claude Code event fires writes a JSON event handler, which Claude Code calls a hook. According to Anthropic's plugin-structure skill, the configuration can have its own file at `hooks/hooks.json` or be placed directly inside the `plugin.json` manifest. No manual registration step is needed, because enabling the plugin registers the handlers, and the events then trigger them automatically.